Doppel, a platform that stops phishing and other social engineering attacks, can create and test a detection fix within hours of a miss, according to Anthropic's case study on the company. A miss here is a detection failure, such as an email given the wrong verdict. The same work previously took days, weeks or months. Doppel does it with Claude, which runs its self-healing loop; that loop used Claude Opus and moved to Claude Fable in November.